# Worked example: three nulls in one Managed Agents update (Python)

This Python call updates an agent in Claude Managed Agents, a beta feature that uses the `managed-agents-2026-04-01` header. It passes `None` three times, and each one has a different effect.

```python
cleared_agent = client.beta.agents.update(
    agent.id,
    description=None,
    metadata={"team": None},
    multiagent={"type": "multiagent_20261001", "workflows": None},
)

print(f"Description: {cleared_agent.description}")
```

**`description=None`** empties the agent's description.

**`metadata={"team": None}`** removes the `team` key and nothing else. Metadata is merged key by key: a key in the request is added or updated, a key missing from the request stays, and a key given a null value is deleted. If the agent also stored an `owner` key, that key would survive this call.

**`"workflows": None`** sits inside `multiagent`, the block that controls how the agent hands work to other agents. A null there resets the one setting to its default, and the call ends with dynamic workflows turned on.

What happens to the rest of the `multiagent` block depends on what was stored. Suppose the agent already had a `multiagent_20261001` block with `subagents` configured. Both sides share the type, so the update merges, and `subagents` keeps its stored value even though the call never mentions it. Had the stored block used the `coordinator` type, the call would swap out the entire block, and the unmentioned settings would take defaults.

Running the same call twice shows no-op detection. The first run changes the configuration and yields a new version. The second run finds nothing to change, so the response carries the same version number and no further version is added.